**An environment variable equivalent of --bare**

*Q: My job runner lets me set env vars but editing the `claude` command line is a pain. Is there a variable that does what `--bare` does, and what do I end up with?*

A: `CLAUDE_CODE_SIMPLE=1` is equivalent to passing `--bare`. Claude Code then runs with a minimal system prompt and the Bash, file read, and file edit tools. MCP tools loaded through `--mcp-config` remain available. Pay attention to authentication: for the Anthropic API in this mode, either set `ANTHROPIC_API_KEY` in the environment or supply an `apiKeyHelper` in `--settings`.

```bash
export CLAUDE_CODE_SIMPLE=1
export ANTHROPIC_API_KEY="<your-key>"
claude
```

Since flags are awkward for you, the `ANTHROPIC_API_KEY` route needs only environment variables.